**Building the Google Cloud URL for a telemetry destination update**

On Google Cloud (Anthropic managed), changing an OpenTelemetry export destination means wrapping the usual Claude API path inside a project-scoped address. Start with the host and the Google Cloud project, and end with the path that the direct API uses for this beta operation, including the destination's `tdst_...` ID:

```
https://claude.googleapis.com/v1/projects/$ANTHROPIC_GOOGLE_CLOUD_PROJECT/locations/global/claudeOrganization/invoke/v1/organizations/telemetry_destinations/$DESTINATION_ID
```

The piece that joins those two halves, with `global` as the location, is `/locations/global/claudeOrganization/invoke`.